**Case study: a nightly Go job that drives a Claude Managed Agents session with nobody watching**

A team schedules an agent to tidy a repository each night. The job uses the Anthropic Go SDK's `client.Beta.Sessions.Events` stream, and in the morning an engineer reads its log. Three choices shape the loop.

**Paused tool calls are denied.** A tool call can stop and wait for the developer's decision, either under `always_ask` or under `auto` with no determination. The job notices this through the `EvaluatedPermission` field of the streamed event. Since no person is present at night, the team's own `approve` function returns false:

```go
func approve(e anthropic.BetaManagedAgentsStreamSessionEventsUnion) bool {
    return false // unattended run
}
```

```go
current := stream.Current()
if current.EvaluatedPermission == anthropic.BetaManagedAgentsAgentEvaluatedPermissionAsk {
    result := anthropic.BetaManagedAgentsUserToolConfirmationEventParamsResultDeny
    if approve(current) {
        result = anthropic.BetaManagedAgentsUserToolConfirmationEventParamsResultAllow
    }
    if _, err := client.Beta.Sessions.Events.Send(ctx, session.ID, anthropic.BetaSessionEventSendParams{
        Events: []anthropic.BetaManagedAgentsEventParamsUnion{{
            OfUserToolConfirmation: &anthropic.BetaManagedAgentsUserToolConfirmationEventParams{
                ToolUseID: current.ID,
                Result:    result,
            },
        }},
    }); err != nil {
        panic(err)
    }
}
```

A daytime version could replace the body of `approve` with a prompt to a person, and the surrounding code would stay the same: Deny is the starting value and Allow needs a true result.

**Tool use is logged by name.** Each `anthropic.BetaManagedAgentsAgentToolUseEvent` adds a line built from `event.Name`, which lets the engineer see which tools the agent used.

**Session errors are recorded without exiting.** For an `anthropic.BetaManagedAgentsSessionErrorEvent`, the job writes `event.Error.Message` to the log and keeps reading, because work in the session can remain open after the error.